**Q: Am I right that what comes out of CodeRabbit's planning system is a requirements document for the whole team, which then gets handed to Claude Code?**

Yes. The output is a collaborative product requirements document (PRD). It is created with full context, validated by stakeholders across the team, and reviewed before implementation starts. Claude Code picks it up and uses it to generate a fine-grained implementation plan. According to Anthropic's May 27, 2026 article on CodeRabbit, the plan also becomes a shared artifact that records what was decided and why. That record helps teams avoid rework, check later that the output matched the original intent, and onboard new engineers.